`approve()` is a function that you write, not part of the TypeScript SDK. In a Claude Managed Agents (beta) event loop it decides a paused tool call by asking a person or applying your own rule, and its answer becomes the `result` of a `user.tool_confirmation` event. For an unattended run the answer should be `deny`, and a client should never reply `allow` to every paused call.

```typescript
await client.beta.sessions.events.send(session.id, {
  events: [
    {
      type: "user.tool_confirmation",
      tool_use_id: event.id,
      result: (await approve(event)) ? "allow" : "deny",
    },
  ],
});
```